**Q: I renamed a tool and now my Claude API request with a web fetch `url_sources` filter fails. Also, what happens to tools I add next month?**

`url_sources` limits which sources can supply URLs to web fetch, and its filters list tools as `tool_reference` objects:

```json
{
  "type": "only",
  "tools": [{ "type": "tool_reference", "name": "run_code" }]
}
```

Every name has to match a tool in the request's `tools` array, and of the right kind: a client tool under `client_tool_results`, a server tool under `server_tool_results`. A mismatch fails the request with an error, so update the filter to the new name.

Later additions depend on the filter type. With `"except"`, a newly added tool counts as a URL source. With `"only"`, it doesn't, because it isn't listed.